### One cap per run, not one pot

*If my Claude Managed Agents deployment starts five sessions and carries the budget below, do they split it between them?*

```json
{
  "budget": {
    "type": "limit",
    "max_list_cost": { "amount": "2000", "currency": "USD" }
  }
}
```

They don't. The amount is in cents, so `"2000"` is $20, and the deployment copies that cap onto each session it starts. Five sessions means five separate $20 ceilings, each measured against that session's own list cost (its consumption priced at public list rates). Nothing in this object limits the deployment's cumulative spend across runs.

You can supply the `budget` object when you create the deployment or later in an update. Session budgets are in beta and need the `managed-agents-2026-04-01` header.